**`bash_code_execution_tool_result` in a stream**

`bash_code_execution_tool_result` is the block that reports a Bash command run by the Claude API's code execution tool, with `stdout`, `stderr`, `return_code` and `content` in its nested result. Under streaming (`"stream": true`), it is not broken into deltas. The stream pauses while the command runs, and the complete block then arrives in a single `content_block_start` event, as every code execution result block does.

```sse
event: content_block_start
data: {"type": "content_block_start", "index": 2, "content_block": {"type": "bash_code_execution_tool_result", "tool_use_id": "srvtoolu_xyz789", "content": {"type": "bash_code_execution_result", "stdout": "   A  B  C\n0  1  2  3\n1  4  5  6", "stderr": "", "return_code": 0, "content": []}}}
```